**Prompt review: a contract summarizer built on Claude**

A developer submitted this prompt for summarizing contracts with Claude:

```text
Summarize this document.
```

The reviewer checked it against the best practices in "Summarization with Claude", the Claude Cookbook guide from August 2024 that teaches summarization techniques with legal documents as its main subject.

*Comment 1: The instruction is vague.* The guide asks for clear, specific prompts. It also suggests constraining the output with instructions such as "don't preamble", where a preamble is introductory text placed ahead of the summary itself.

*Comment 2: There are no examples.* The recommendation is a minimum of 2, so a single sample summary would still fall short.

*Comment 3: Contracts belong to a specialized domain.* For domain-specific documents the guide recommends guided summarization, meaning a prompt that steers Claude toward what matters in that kind of text.

The revised prompt, with illustrative topics chosen by this team:

```text
Summarize the contract below. Cover the parties,
the main obligations and the key dates. Don't preamble.

Example 1: [contract and its summary]
Example 2: [contract and its summary]

Contract: [text]
```

*Comment 4: This one lies outside the prompt.* The guide's list of best practices ends by asking builders to consider the ethical implications and limitations of AI-generated summaries. The reviewer asked the developer to write down those considerations for this contract tool before approving the change.